**Q: New to this. If I don't handle trademarks, will the ip-legal setup still quiz me on brand protection and on escalating clearance results?**

It won't. In the cold-start-interview skill of the ip-legal plugin (Anthropic's claude-for-legal repository), Part 6, brand protection, is skipped if trademark is not among the IP areas you selected. Part 5, escalation, covers only the finding types your areas produce: clearance only if you do trademark work, FTO (freedom-to-operate) only if you do patent work, and OSS only if you do open source work. A similar rule applies to invention intake, if that part is added: the "patent filing strategy" field in the practice profile is skipped when patents are not in your mix.